Kwame asked Claude Code to fix a currency conversion bug in his web shop, and the change broke a test. He has since reworded his request four times, making it more detailed and more insistent, and the result is still wrong.

When Claude Code produces an incorrect result, the better move is to give the failure back to Claude. Pasting the error message or the failing test is far more effective than rephrasing the original request.

So Kwame stops editing his wording. He runs the test again, copies the failing test or the error message it prints, and pastes that into Claude Code as his next message. The Claude Code champion kit, a guide for engineers who help teammates adopt the tool, suggests this same response whenever a colleague reports, "It produced an incorrect result."